# Troubleshooting: Inference hooks activities stopped appearing in the compliance feed

**Symptom.** `GET /v1/compliance/activities` in the Compliance API no longer shows per-request Inference hooks activities, although people are still sending requests. Inference hooks inspection calls an endpoint belonging to the organization, which answers allow or deny.

**What to check.** Look for an `inference_hooks_circuit_breaker_tripped` activity. It means that calls to the endpoint crossed a failure threshold, so the circuit breaker tripped automatically and suspended inspection to protect live traffic. No per-request Inference hooks activities are recorded for as long as the breaker stays tripped.

**What happened to requests.** They follow the organization's failure handling setting. The activity's `fail_mode` field shows the setting in effect at the trip:

- `"fail_open"`: requests go through without inspection.
- `"fail_closed"`: requests are rejected.

`trigger_reason` is currently always `"webhook_error"`, which stands for repeated failures of calls to the endpoint. The optional `surface` field, with values such as `"claude-ai"` or `"claude-code"`, names the product surface of the request whose failure tripped the breaker.

**Recovery.** Repair the endpoint first. Inspection resumes by itself once the endpoint again gives a valid allow or deny answer to Anthropic's test request, at least 3 minutes after the trip. An administrator can also end the tripped state by re-enabling inspection.

**If inspection stays off after the repair.** Ask whether an administrator did either of these after the trip:

1. Saved the Inference hooks settings, even with nothing changed.
2. Generated a new signing secret.

Either action cancels the automatic recovery, and inspection remains off until an administrator re-enables it.